**A new Claude model came out, but my Java SDK has no constant for it**

*Since `Model` is an enum in the Anthropic Java SDK, I figure I'm stuck until I can upgrade the dependency. Same for a new beta header. Right?*

No, because `Model` isn't a closed Java `enum`. Enum-like classes in the Anthropic Java SDK, `Model` and `AnthropicBeta` among them, are open types. Each has a factory method, `of(String)`, that takes any string, so a model or beta header released after your SDK version is still usable:

```java
import com.anthropic.models.beta.AnthropicBeta;
import com.anthropic.models.messages.Model;

Model model = Model.of("some-new-model");
AnthropicBeta beta = AnthropicBeta.of("some-new-beta-2026-01-01");
```

Both strings here are placeholders, so substitute the real model name or beta header. Note the packages: `Model` lives in `com.anthropic.models.messages`, and `AnthropicBeta` in `com.anthropic.models.beta`.